Marta, a freelance backend developer, switched off a formatting add-on in her personal Claude Code settings. It still loaded when she opened a client's repository. The add-on is a Claude Code plugin, and she had set it to `false` in `~/.claude/settings.json`, her user settings file.

Claude Code explains the conflict on the plugin's row. She can run `claude plugin list` in her shell or type `/plugin` inside a session. The row shows `Disabled in ~/.claude/settings.json but still loads`, followed by the source that enables the plugin, such as:

```text
— project settings enable it, which overrides your user setting
```

The message means that a source with higher precedence sets the plugin to `true`, and that value overrides her `false`. Project settings are only one of the sources that the message can name, so she reads the text after the dash to learn which one applies.